**Licenses listed by the nextflow-development skill**

The nextflow-development skill, which runs nf-core pipelines on local or public sequencing data as part of the bio-research plugin in Anthropic's knowledge-work-plugins repository, ends with the licenses of three pieces of software it relies on. nf-core pipelines are under the MIT License. Nextflow is under the Apache License, Version 2.0. The NCBI SRA Toolkit is in the public domain.